The ingress/egress graph in the claude-tag-oncall charts reference, which shows traffic in and out at a boundary, breaks the change down by source→destination pair. The breakdown is drawn as stacked areas over the window or as ranked bars for the spike window, sorted so that the pair carrying the change leads. Pairs are ranked by growth against a pre-spike baseline and not by absolute size, since the biggest steady flow would otherwise always be first and say nothing.